Three sets of values make up the `anthropic-beta` header when memories are listed through the Anthropic Terraform provider. The first is `agent-memory-2026-07-22`, which is always sent and does not have to be configured. The second is whatever the provider's own `betas` contains. The third is any further values given as a list of strings in the optional `betas` argument of the `anthropic_beta_memories` data source. The block below sets no `betas` and still sends `agent-memory-2026-07-22`.

```hcl
data "anthropic_beta_memories" "all" {
  memory_store_id = "memstore_..."
}
```